**Q: I'm new to headless bots. How does the Zoom Meeting SDK for Linux deal with callbacks, and how does it get audio devices on a server?**

Two components handle this, as described by the `meeting-sdk/linux` skill in the Zoom plugin (anthropics/knowledge-work-plugins). For callbacks, the SDK uses a GLib event loop, which provides asynchronous event handling. For sound, it integrates with PulseAudio, which supplies virtual audio devices in headless environments, meaning machines running with no GUI. Both appear in the skill's development dependencies: the Ubuntu package list includes `libglib2.0-dev` and `pulseaudio`, and the CentOS list includes `glib2-devel` and `pulseaudio`. For audio trouble inside Docker, the skill directs you to the PulseAudio setup part of `references/linux-reference.md`.